A Team or Enterprise organization that wants its members to face fewer steps when they connect GitHub and set up a cloud environment for Claude Code can shorten that process with one toggle. An Owner opens **Organization settings > Claude Code** at claude.ai/admin-settings/claude-code and switches on **Quick setup**. Until an Owner does so, the setting stays off, because off is its default on both plans.